Claude Mythos 5.1 matches Claude Fable 5.1 in capabilities, specifications and pricing, but only verified organizations can use it. Verification happens through Anthropic's verification programs, of which the Cyber Verification Program is one example. An organization has two routes for requesting access to Claude Mythos 5.1. It can apply to whichever program covers its use case, or it can get in touch with its account team at Anthropic, AWS or Google Cloud.